**Onboarding memo: the four text fields in our research agents**

Welcome to the team. Our research feature uses Claude Managed Agents (beta) with two agents: a lead that coordinates and a low-cost worker that reads. Each has a `description` and a `system` prompt, passed to `client.beta.agents.create(...)` in Python. Before you edit them, here is what each one says.

*Worker `description`.* "Fast, low-cost, read-only researcher. Give it one well-scoped question; it searches, reads, and reports findings with sources." The first sentence names the role, and the second explains how to use the agent.

*Lead `description`.* "Plans and synthesizes research. A copy can be spawned to own one large sub-analysis." It follows the same pattern of role plus usage note.

*Worker `system`.* "Answer exactly the question you are given. Search and read as much as you need, then report concise findings with a source URL or file path for every claim." Only a subagent's report returns to the coordinator, so the prompt asks for short findings with a source behind each one.

*Lead `system`.* This prompt makes three decisions:

1. Independent, reading-heavy questions go to Web researcher, one self-contained task per spawn, with several spawns in parallel.
2. When the questions outnumber what a few spawns can cover, the lead starts a workflow run that gives each question to Web researcher.
3. Verification and the final synthesis stay with the lead, as does planning.

The roster also contains `{"type": "self"}`, which lets the lead spawn a copy with the same model, system prompt and tools, minus the ability to delegate further. The prompt reserves that copy for a sub-analysis that needs the lead's full capability. Please keep that restriction, since ordinary reading belongs on the smaller model.